Priya builds a support assistant on the Claude API with Anthropic's Python SDK. She turned on prompt caching, which stores an already-processed prompt prefix server-side for reuse, yet each response reports a large cache write and zero cache reads. Her system prompt begins like this:

```python
stamped = f"Current adjuster session started: {datetime.now().isoformat()}\n\n" + STABLE_PREFIX
```

The timestamp differs on every call, so the block marked with `cache_control` never matches an earlier one. Every request pays for a fresh write and none gets a read. The remedy is to keep the system prompt byte-stable and send the time in the user turn:

```python
system=[{"type": "text", "text": STABLE_PREFIX, "cache_control": {"type": "ephemeral"}}],
messages=[{"role": "user", "content": f"[session_started={datetime.now().isoformat()}]\n{question}"}],
```

Claude still receives the time, and later calls can read the system prompt from cache.